**Reading three streams: which one permits the tool to run?**

An agent on Claude Sonnet 5.6 streams Claude API requests with a `book_room` tool that sets `strict: true` (strict tool use, which holds the input to its schema). Three logs follow, each with a verdict.

*Stream A.* A `content_block_start` opens the call, several `input_json_delta` events arrive, and then about 30 seconds pass between two pings. More input follows, then `content_block_stop`, a `stop_reason` of `tool_use`, and `message_stop`. **Run the tool.** The gap was normal: structured outputs stream in larger pieces, and pings can be 30 seconds apart in a long pause, so the idle timeout must tolerate it. The response may hold fewer calls than Claude made, even though it succeeded.

*Stream B.* On a message thread, part of the call arrives and the stream ends with an `error` event because the output never matched the schema. **Do not run it.** The request was valid. Discard the output and handle it as `stop_reason: "schema_enforcement_failed"`. Amazon Bedrock signals this failure on Claude Sonnet 5.6 and Claude Opus 5.6 with the same event on a stream, or with a 400 otherwise.

*Stream C.* The SDK stream helper's final message ends with a `tool_use` block, but `stop_reason` has another value. **Do not run it.** The block's input can be incomplete. Both conditions are required: `stop_reason` is `tool_use`, and `message_stop` has arrived.

These verdicts assume that execution waits for the stop. With the SDK option `run_tools_eagerly` / `runToolsEagerly`, a complete call can run earlier, so the room may be booked before the `stop_reason` is known.